**Our team uses Claude on Google Cloud, the Anthropic-managed option. What URL do I call to archive an environment there, and how do I authenticate?**

On Google Cloud (Anthropic managed), the beta Archive Environment call goes to `claude.googleapis.com`, with your project and workspace ID in the path ahead of `/invoke/v1/environments/{environment_id}/archive`. Authentication uses a gcloud application-default access token:

```bash
curl https://claude.googleapis.com/v1/projects/$ANTHROPIC_GOOGLE_CLOUD_PROJECT/locations/global/workspaces/$ANTHROPIC_GOOGLE_CLOUD_WORKSPACE_ID/invoke/v1/environments/$ENVIRONMENT_ID/archive \
    -X POST \
    -H 'Content-Length: 0' \
    -H 'anthropic-version: 2026-10-21' \
    -H 'anthropic-beta: managed-agents-2026-04-01' \
    -H "Authorization: Bearer $(gcloud auth application-default print-access-token)"
```

The location segment in this URL is `global`. The request has no body, hence `Content-Length: 0`, and the token printed by `gcloud auth application-default print-access-token` is passed as the Bearer value. Once archived, the environment can't be used for creating new sessions.